**Reusing a setup that already works**

Amara built a working setup for Claude Desktop on third-party (3P) by filling in the app's settings window on her Linux laptop. Now she is retyping it into a text editor so that her analytics team's machines can be centrally managed.

Retyping isn't needed. In the in-app configuration window (**Developer → Configure Third-Party Inference…**), she clicks **Export**, chooses **JSON config**, and saves that file, unedited, as `/etc/claude-desktop/managed-settings.json`, the managed source on Linux.

Each device should be updated first, because earlier versions of Claude Desktop reject the exported file. There is one exception to leaving the export untouched: when setting up `sshHostProgramsPreinstalled`, its keys go at their nested places in the export. The saved file must also pass the app's ownership and permission checks, which include root ownership and no group or world write access.